**Server timeout rules for resumable batch requests**

The server timeout isn't configurable for a Claude Message Batch request that uses Resumable Messages (beta). Such a request can't set `server_timeout_minutes`, which is `serverTimeoutMinutes` in the Java and PHP SDKs and `ServerTimeoutMinutes` in C# and Go. On reaching the default timeout, the request might keep running instead of stopping. Should it pause, the developer resumes it in the same way as any other pause.